Elena, a freelance mobile developer on a short contract, has connected none of the client's systems to Claude. She still has to post a tidy daily update and wonders whether she can get help without any integrations.

She can. The `/standup` skill in the Engineering plugin, from Anthropic's knowledge-work-plugins repository, has a standalone mode marked "always works". Standalone means that no connectors, the links between Claude and outside tools, are needed. Elena tells Claude what she worked on, for example that she fixed a login screen crash, plans to start on push notifications, and is waiting on design files. The skill has Claude structure that into the daily standup format of yesterday, today and blockers, and keep it concise and action-oriented. Her own account of the day is the input, so nothing has to be pulled from another system.